**Where lasting instructions belong in Claude Code**

Conventions that Claude should follow at all times in a project belong in CLAUDE.md. A persona that should persist, that you want to switch to and from, and that is shared across a project belongs in an output style. For either need, Claude Code points you to these features in place of its system prompt flags (`--system-prompt`, `--system-prompt-file`, `--append-system-prompt`, and `--append-system-prompt-file`), which set prompt text from the command line.